# Timetable for the hours after a workspace gets its first bucket

Selecting or attaching an Amazon S3 bucket under Enterprise Frontier Safeguards (EFS, in beta) tells Anthropic to store a workspace's Sealed Safety Data in your cloud account. The switch isn't immediate, and several separate waits apply.

| Time span | Counted from | Meaning |
| --- | --- | --- |
| 1 minute | A 503 with code `storage_not_ready` on a Messages API request (Claude Platform) | Try the request again |
| 10 minutes | The change | The usual time for it to take effect, though it can take longer |
| 10 more minutes | The first new object under `slab/` or `safeguards-data/slab/` | Test requests only |
| Up to 2 hours | The change, if it also turns off Anthropic Human Review | Anthropic's review team might still review the workspace's data |
| 4 hours | The change | With no new objects under either prefix, contact your Anthropic account team |

The two 10-minute spans are different. The first is an estimate. The second is a required wait that begins only when objects show up, and it exists because Anthropic's servers don't all pick up the change at the same moment. Until it ends, Sealed Safety Data might go to Anthropic-managed storage, so every request should be a test with no sensitive data.

The Claude Console's status label doesn't shorten any of these waits. **Storage destinations** can list the bucket as **Active** while the change is still pending and nothing has arrived.

A shared bucket needs other handling. When a second workspace already writes to it, fresh objects don't reveal whether this workspace has switched. Ask your Anthropic account team before real traffic starts.